Hana, an engineer at a biotech startup, wants one script that pulls both usage reports and spending caps for her company's Claude account. She needs a credential and assumes she'll have to request two.

One Admin API key can do it, but she can't create it herself. Only the Primary Owner of the Claude Enterprise parent organization can. That person signs in, goes to Organization settings > API, finds the Keys section, creates a key, names it and selects scopes. Scopes from different APIs can be combined, so the key can hold both `read:analytics` and `read:spend_limits`.

The secret starts with `sk-ant-api01-` and is shown in full only once, so the Primary Owner should copy it into a secrets manager right away. The Claude Enterprise Admin API is in public beta for Enterprise plans with usage credits enabled.